Twelve new hires started at a logistics firm on Monday, and their Claude accounts were supposed to be set up automatically. Ines, the identity engineer, has been messaging each person to ask whether it worked. A single query to Anthropic's Compliance API replaces those messages. User provisioning through SCIM is logged in the activity feed under three types: `scim_user_created` when a SCIM user is provisioned, `scim_user_updated` when one is updated, and `scim_user_deleted` when one is deleted.

```
GET /v1/compliance/activities?activity_types[]=scim_user_created
```

Ines counts the entries against her list of twelve. A page can hold fewer than `limit` activities while `has_more` is `true`, so she passes the response's `last_id` as `after_id` and continues until `has_more` is `false` before deciding that anyone is missing. For staff who have left, she swaps in `scim_user_deleted`.